The best practices reference of the mcp-builder skill, kept in Anthropic's anthropics/skills repository on GitHub, lists four qualities that an MCP server's name should have. The name should be general. It should describe the service being integrated. It should be easy to infer from the task description. Finally, it should carry no version numbers. The reference's own examples, such as `jira_mcp` for Python and `jira-mcp-server` for Node/TypeScript, name the service and include no version.